Dmitri, a finance analyst at a retail software firm, is drafting next year's tooling budget. His company has an existing spending commitment with Anthropic and holds some credits. He needs to know which of these could pay for a new coding agent, and whether any cost would fall outside them.

The agent is Kilo by Anaconda, which offers linked billing in beta. An organization that Anthropic bills directly for the Claude Platform can link it in Kilo by Anaconda, and Anthropic then bills the Claude usage there. That usage can be paid from an existing Anthropic commitment or on a pay-as-you-go basis. Two limits affect Dmitri's spreadsheet. Some credits can't be used, so he should not assume his company's credits apply. Any subscription that Kilo by Anaconda charges is billed separately, so it belongs on its own budget line.